`PreToolUse:<tool> hook failed` is a notice that can appear in the Claude Code transcript view, opened with `Ctrl+O`. When the hook's stderr is shown under it, the notice marks a non-blocking error: the `PreToolUse` hook, which fires before a tool executes, did not stop the call. Not every event reports failures this way. On some, such as `Notification`, a synchronous command hook can fail without any notice appearing.